The harness-integrity sha in `runner-scaffold.mjs`, the claude-api skill's eval runner for Claude apps, is a change detector limited to the files it digests. Apart from the runner file and lockfile, it covers only what `harness_paths` in `_state.json` lists, and it does not cover `node_modules/`. It is not the security boundary for unattended execution. Once the hillclimb loop, which iterates over variants, allowlists the runner command for unattended rounds, the allowlist entry fills that role.